**Platform comparison: on-demand compaction through AWS**

On-demand compaction lets an application request a conversation summary from Claude with the `compaction` parameter and continue from the returned `compaction` block. It is in beta (`compact-2026-09-04`) on three AWS routes, and each supports a different set of models.

| Family | Amazon Bedrock (Messages API) | Amazon Bedrock (bedrock-runtime) | Claude Platform on AWS |
| --- | --- | --- | --- |
| Claude Fable | 5.1, 5 | 5.2, 5.1, 5 | 5.2, 5.1, 5 |
| Claude Mythos | 5.1, 5 | 5.2, 5.1 | none listed |
| Claude Opus | 5.5, 5, 4.8, 4.7 | 5.6, 5.5, 5, 4.8, 4.7, 4.6 | 5.6, 5.5, 5, 4.8, 4.7, 4.6 |
| Claude Sonnet | 5.5, 5 | 5.6, 5.5, 5, 4.6 | 5.6, 5.5, 5, 4.6 |
| Claude Haiku | 5.5 | 5.5 | 5.5 |

Amazon Bedrock's Messages API has the shortest list. It lacks Claude Fable 5.2, Mythos 5.2, Opus 5.6, Opus 4.6, Sonnet 5.6 and Sonnet 4.6, all of which bedrock-runtime covers. It is, however, the only one of the three that lists Claude Mythos 5.

The bedrock-runtime route and Claude Platform on AWS match in every family except Mythos. A team that wants Claude Mythos 5.2 with this feature through AWS has bedrock-runtime as its listed option.

The bedrock-runtime route also differs in how it is called. The feature is available through the InvokeModel API, and the beta is sent in the request body.